**I keep writing things like "the second button from the left" and it's clumsy. Can I just point at something in the simulator for Claude?**

Yes, with **Select element** in Claude Code Desktop's iOS Simulator pane (public beta, macOS). It requires Claude Desktop v18.58791.0 or later.

1. Click **Select element** in the controls under the device. If the pane is too narrow to show that button, open the **More actions** menu under the device and choose **Select element** there.
2. Click the element on the device screen, such as a button or a label, then click **Add to chat** in the card that opens.
3. Click the **Select element** button or menu option a second time to tap and swipe in the app again.